When someone can't message Claude privately in Slack even though the organization has Claude Tag enabled, any one of four checks may have failed. The person may have no connected Claude account and also not qualify as a full, non-guest member of a workspace where Claude Tag is on, within the limited time the organization pays for. On Enterprise Grid, their home workspace may be unpaired. Two settings on the Claude Tag page complete the list: `Who can tag Claude` has to include them, since it covers direct messages as well, and `Allow direct messages` has to be on.